**Serve the Python `app` on its own, not mounted**

Mounting your Python MCP server's `app` inside a different app breaks a server built for Claude's experimental connector file transfers. It needs to run as a separate process of its own. You can recognize the mistake from two signs that appear together: requests get an HTTP `500` status, and the server's log contains the message "Task group is not initialized".